**Which comes first in `$@`: my launcher's options or the Claude Code command?**

*I assumed Claude Code appends my extra options at the end, so `exec "$@"` could stay untouched. Is that right?*

No, the order is the reverse. When the `CLAUDE_CODE_PROCESS_WRAPPER` value includes arguments after the launcher's path, the script receives those first, and the Claude Code command follows them. With the value `/opt/corp/launcher --profile cc`, `$1` is `--profile` and `$2` is `cc`.

Your corporate launcher must drop those leading arguments, for example with `shift`, before it runs `exec "$@"`. Everything that remains belongs to Claude Code and has to be passed on as it arrived, with nothing reordered, absorbed or added.

The variable needs Claude Code v2.1.208 or later and has no effect on Windows.